**Q: Our IT lead forwarded the vendor's Anthropic link at 9 a.m., and we're meeting at 3 p.m. to pick between our two Claude organizations. Fine, right?**

The meeting is well placed, but that link won't survive until then. A vendor's link to the Verification Portal, Anthropic's site for applying to programs such as Enterprise Frontier Safeguards (in beta), lasts about an hour. One sent in the morning will have expired by mid-afternoon.

Hold the meeting first. A company with more than one Claude organization should settle which organization applies before anyone opens the link. Once that's decided and your company details are gathered, ask the vendor for a new link, open it, and sign in to the organization you chose.